**Q: I'm new to promoting Claude Code on my team. Should I book a one-on-one walkthrough with everyone who shows interest?**

No. The Claude Code champion kit in the Claude Help Center treats pairing and walkthroughs as optional, with 0–30 minutes a week set aside for them. Save that time for colleagues who are genuinely blocked.

When someone asks for a session, offer the Quickstart link first, and schedule time only after that. A teammate who is simply curious gets the link, while one who remains stuck is a good candidate for pairing. This ordering helps keep the champion role, the engineer who helps a team adopt Claude Code, from turning into an additional support responsibility.